When a federation rule should accept only JWTs whose top-level claims hold particular string values, such as an `event_name` of `push` and a `ref` of `refs/heads/main`, those values are written as exact-match `{claim: value}` pairs. In the Anthropic Terraform provider the pairs go in the `claims` map of the `match` block on `anthropic_federation_rule`. Claims with non-string values cannot be matched by this map, and the `condition` attribute of the same block is used for them instead.

```terraform
match = {
  claims = {
    event_name = "push"
    ref        = "refs/heads/main"
  }
}
```